**Seems odd: the HIPAA setup lives inside the Claude Console. So the Console itself must count as covered, yes?**

No. Using the Claude Console to configure HIPAA readiness and using it to process data are treated differently. Enabling HIPAA readiness from Console settings is supported, and eligible organizations can review and execute the Business Associate Agreement (BAA) there. Processing protected health information (PHI) through the Console interface is not covered under HIPAA readiness. That exclusion still holds after your organization has accepted the BAA and the configuration is active. HIPAA readiness applies to eligible features of the Claude API (`api.anthropic.com`), so requests that carry PHI belong there rather than in the Console interface.